**Does the Claude API normalize model names? Our config stores versions with dots, the way people write them in chat, and I assumed it would sort that out.**

It doesn't. The `model` parameter has to carry an exact model ID, and a near miss counts as a typo that returns 404 `not_found_error`. Swapping a hyphen for a dot is enough to break the request:

```
claude-sonnet-4.6   -> 404, typo
claude-sonnet-4-6   -> correct spelling
```

Store the IDs in your config exactly as the models documentation prints them. Aliases are accepted as well, for example `claude-opus-5-6`. If a correctly spelled ID still gives a 404, the model may be retired or unavailable to your organization, and `GET /v1/models` shows which models your organization can use.